Organization-wide coverage is possible for a single federation rule in Claude Platform's Workload Identity Federation. Ordinarily a new rule names one workspace through `workspace_id`, and that field is mandatory at creation unless the rule opts into all workspaces. A create request with neither setting does not meet the requirement. To make the rule available in each workspace the organization has, give the boolean `applies_to_all_workspaces` the value `true`.